**Before I wire a stronger Claude model in to coach a cheaper one, what should I check?**

That shape is called an advisor, and it suits a lower-cost model that stalls only on hard decisions. It can help only when your model consults it, so do two checks first: price the advisor's model working alone at low effort, and measure the consult rate, meaning how often your model asks for advice.

Confirm too that you have the right shape. Anthropic measured a second model in two forms, and the other is an orchestrator, which splits work that exceeds one context window and hands the parts to lower-cost models. If size is your problem, the orchestrator is the match.